**Interleaved thinking on Claude Sonnet 5.5**

Interleaved thinking means that Claude Sonnet 5.5 may think before its first tool request and again after it reads tool results. No beta header is needed for it. The Claude Cookbook's single-tool weather example demonstrates the behavior through the Claude API with adaptive thinking: the first response opened with a signed thinking block before the `weather` call, and the follow-up response contained a second signed thinking block. That second block came after the tool result had been sent and ahead of the final text answer, and it dealt with the weather data that had been returned.